**Zoom Windows SDK auth gave me result 1. I figure 1 means true, so it worked?**

No, 1 is a failure. The Zoom plugin, a partner-built Claude plugin in Anthropic's knowledge-work-plugins repository, has a table of `AuthResult` codes, the values that the Zoom Windows SDK passes to the `onAuthenticationReturn` callback. Success is code 0, `AUTHRET_SUCCESS`, and the next step after it is to continue to join the meeting. Code 1 is `AUTHRET_KEYORSECRETEMPTY`, which means that the SDK Key or Secret is empty. The plugin's suggested solution for code 1 is to check the JWT (JSON Web Token) that the app supplied for authentication.